Changing the networking scope of an environment variable credential in a vault is a full replacement, not a merge. Whatever scope an update request sends through the Claude API takes the place of the entire stored one, so the request needs to describe the complete scope that the credential should have afterward. The field that behaves this way is `networking`, found in the `auth` object of the beta Update a Credential endpoint when `type` is `"environment_variable"`.